**I assumed Claude would just give me a few paragraphs describing each customer type. Is that all you get from a persona request?**

You can get considerably more than paragraphs. Claude can analyze Intercom conversations, HubSpot deal notes, interview transcripts and survey responses to find behavioral segments, meaning groups of customers who use the product in similar ways. It then builds an interactive artifact that works as a persona explorer. You click between personas, move through clickable journey stages from first contact to daily use, and see the specific pain points at each stage alongside actual customer quotes that show where people get stuck and why.